# The two stages at Code with Claude: Extended Tokyo

Alongside its workshops, Code with Claude: Extended Tokyo (scheduled for 11 June 2026) had two stages, and Anthropic introduced each with a claim about building software.

The Founder stage rested on Anthropic's view that, when anyone can build, a founder's edge lies in knowing what to build and sticking with it. It was billed as a place where founders and technical leaders from startups built on Claude would go through their bets, their road from prototype to first revenue, and their judgement calls. The schedule included "Building AI-native across industries with NTT, Mizuho and Mercari," with Carlos Donderis of Mercari, Takashi Ebihara of NTT Inc and Tatsuto Fujii of Mizuho Financial Group, Inc. Hitoshi Tsuyuki and Sumiki Hori of Tsukumo Labs Inc. were listed for "The last mile is the spec," and Kenta Yamamoto of primeNumber Inc. for "Code less, query more with sub-agents and data." Anthropic's Jarred Sumner was to present "Rewriting Bun in Rust."

The Builder stage started from a different claim: that a person no longer needs a CS degree or an engineering team to ship real software, but needs a problem they understand and the will to solve it. Anthropic promised working demos, real code and the techniques behind each. Jason Tangen of the University of Queensland was listed for "What happens when domain experts can finally build." Yuta Hayashi of Determinant, Inc. was to present "How to integrate Claude into your daily life" in Japanese. Hayashi was also listed for "Same model, three different worlds: Japan, India, Australia," with Jason Bigman of Anthropic, Rye Smith of Spruik Co. and Sumeet Doshi of HaemoLink.